An IT administrator at an advisory firm has to tell staff which of Anthropic's finance tools they can open under their current subscriptions. As of February 5, 2026, the answer split in two. Claude Opus 4.6, Cowork, and Claude in Excel were available on all paid Claude plans, though Cowork was a desktop-only research preview that started with Mac. Claude in PowerPoint had narrower access: it was a research preview available only to users on Max, Team, and Enterprise plans. So an employee on a paid plan outside those three could use the model, Cowork and the Excel product, but not the PowerPoint sidebar. These terms describe availability on that date.